A computational biologist gets an odd result from a file he found on Synapse and suspects an earlier step in its preparation. He needs to know what was done to the data and what it was derived from.

The Synapse.org connector lets Claude retrieve provenance information for entities in Synapse, which helps a researcher understand past data processing. With the connector set up in Claude, he can ask about a single file: "What's the processing history for file syn51543273?" To trace a dataset back to what it depends on, he can ask: "Show me the data lineage and upstream dependencies for the dataset syn68719289." The access controls defined for each Synapse project govern the data he can reach.